Dmitri is designing a database table to mirror the certificates on his company's tunnels and needs to know which columns to create before he writes the import.

The example 200 response of the Claude API's List Tunnel Certificates endpoint, `GET /v1/tunnels/{tunnel_id}/certificates`, shows seven fields on each object in `data`: `id`, `archived_at`, `created_at`, `expires_at`, `fingerprint`, `tunnel_id` and `type`. The `type` value is `"tunnel_certificate"`.

```json
{
  "id": "id",
  "archived_at": "2019-12-27T18:11:19.117Z",
  "created_at": "2019-12-27T18:11:19.117Z",
  "expires_at": "2019-12-27T18:11:19.117Z",
  "fingerprint": "fingerprint",
  "tunnel_id": "tunnel_id",
  "type": "tunnel_certificate"
}
```

He makes one column per field, with three of them holding timestamps. His schema may need revisiting, because the Tunnels API is in research preview and may change without a deprecation period. Calls require the header `anthropic-beta: mcp-tunnels-2026-06-22`.